An orchestra's music librarian relies on an assistant pinned to `claude-opus-4-6`, and its volunteer developer prefers not to change models mid-season. He now wants it to search a publisher's hosted score-rental tool server and fears that only the newest models can do so.

The upgrade can wait. The MCP connector, a beta Messages API feature that reaches remote Model Context Protocol (MCP) servers without a separate client, supports these Claude 4-series models:

- Opus: `claude-opus-4-8`, `claude-opus-4-7`, `claude-opus-4-6` and `claude-opus-4-5-20251101`
- Sonnet: `claude-sonnet-4-6`
- Haiku: `claude-haiku-4-5-20251001`

Since `claude-opus-4-6` is among them, the developer leaves `model` as it is. In Python he calls `client.beta.messages.create`, puts the publisher's server in `mcp_servers`, adds an `mcp_toolset` entry to `tools` whose `mcp_server_name` matches the server's `name`, and passes the connector's beta value in `betas`.